**Order of steps for a Zoom Video SDK session in Flutter?**

The `zoom-video-sdk-flutter` skill, part of the partner-built Zoom plugin for Claude in the anthropics/knowledge-work-plugins repository, lays out five stages:

```
init -> joinSession -> media/control -> leave -> cleanup
```

Initialization comes first, followed by `joinSession`. The media and control stage happens once the session has been joined. Leaving comes next, and cleanup is listed as its own final stage after leave. The skill links a concept document called Lifecycle Workflow, at `concepts/lifecycle-workflow.md`, for this sequence.